**`plugin.json` and the README as the origin of plugin listing text**

`plugin.json` and the README of the live version supply the name and short description of a plugin's listing in the Claude directory. To change that text, the developer edits those files and publishes a new version by pushing to the branch or tag the directory tracks. One exception applies: if an Anthropic reviewer edited either field during review, the listing keeps the reviewer's text.